`code_execution_20260120` is a version of the Claude API code execution tool. It adds REPL state persistence, and it is the minimum version for programmatic tool calling. Adopting it needs no beta header. A developer sets the tool's `type` to the version string:

```
type: "code_execution_20260120"
```

Supported models are Claude Fable 5, Claude Mythos 5, Claude Opus 4.5 and newer, and Claude Sonnet 4.5 and newer.